**Q: I assumed `user.interrupt` only stops the agent from talking, and background scripts carry on. Is that how it works?**

No, it goes further than that. In a Claude Managed Agents session with async tools (beta, header `managed-agents-2026-04-01`), a `user.interrupt` event ends every open script of the threads that it reaches. It also closes the open tool calls of those scripts.

The scope is the set of threads the interrupt reaches, and within those threads nothing is spared: a thread with a test run and a data import both open loses both. To stop something narrower, you can end a single custom tool call with an error result, or ask the agent in a `user.message` to end one script, which it might not do.